Calling `events.list` on `client.beta.sessions` is the polling route to the events of a Claude Managed Agents session in TypeScript. Its argument is the session's ID. The awaited result exposes the events in a `data` property that you can walk with an ordinary `for...of` loop, and every entry has a `type` and an `id`.

```typescript
const events = await client.beta.sessions.events.list(session.id);
for (const event of events.data) {
  console.log(`${event.type}: ${event.id}`);
}
```

Here `client` is an `Anthropic` instance from `@anthropic-ai/sdk`, and the method is part of the SDK's beta namespace.